**My guess is that trust in AI agents is toughest to win on long, complicated jobs. Does Atlassian's experience back that up?**

It does. Anthropic's Atlassian case study says trust is hardest to earn on complex, long-running tasks, which are also the most valuable, because a wrong answer compounds the longer an agent works. Whether customers trust agents depends on how the agents are deployed, what they can access and what they return. The problem grows as Atlassian opens hundreds of AI capabilities in more than 20 apps to agents. Sherif Mansour, Atlassian's Head of AI, said: "Scale, complexity, and trust seem to be the three biggest themes that keep coming up over and over again."